**Sending a user to a web page: three required fields**

Diego's server for a print shop needs users to visit a page to finish a setup step. He copies the habit from his form prompts, leaves out `mode`, and writes only a message and a link.

That request is incomplete. In the Model Context Protocol (MCP), specification 2026-07-28, a server asks the user for information through the client with `elicitation/create`, and the URL variant, `ElicitRequestURLParams`, has three fields that are all required. The `mode` must be `"url"`, the `message` explains to the user why the interaction is needed, and the `url` is the address the user should navigate to. Form mode differs on this point: there `mode` is optional, whereas URL mode has to state it explicitly.

```json
{
  "mode": "url",
  "message": "Please finish setting up your account to continue.",
  "url": "https://mcp.example.com/ui/setup"
}
```